**Claude for Manufacturing already has our labor and burden rates. Why does onboarding ask separately what an hour of downtime costs? Surely it can calculate that.**

The plugin's `onboarding` skill rules the calculation out: "Downtime cost per hour is asked, never derived." It gives two reasons. A number built from labor and burden understates the cost, because it omits lost contribution and the cost of the missed commitment. Also, the plant's own figure is the one its people will defend in a production meeting. The figure matters because it lets the morning report price a stoppage in dollars rather than minutes. If your plant has no such figure, the skill has Claude record a placeholder and add a row to the gaps list, as with any other missing value.